**Greenfield setup on Claude Platform on AWS. Can my first Terraform run create the very workspace that the Anthropic provider block points at?**

No, that workspace has to exist before you run `terraform plan`. On Claude Platform on AWS, and equally on Claude Models on Google Cloud (Anthropic managed), the provider block's `workspace_id` names the workspace that the Anthropic Terraform provider acts in. It takes the place of `organization_id`, which the Claude API requires. Have the workspace ready first, and then put its ID in the block.

Don't read the argument as a permission setting. What your cloud credentials can reach is determined by your cloud's IAM, not by `workspace_id`.